**The `jwt-bearer` grant in MCP Enterprise-Managed Authorization**

`urn:ietf:params:oauth:grant-type:jwt-bearer` is the grant that a Model Context Protocol (MCP) client uses to exchange an ID-JAG for an access token under the Enterprise-Managed Authorization extension. The ID-JAG (Identity Assertion JWT Authorization Grant) comes from the enterprise identity provider, and the exchange takes place at the token endpoint of the MCP Authorization Server. The client must not redirect the user to the MCP Authorization Server's authorization endpoint.